**Q: I assumed `startupTimeout` just makes Claude Code wait patiently for my plugin's LSP server. Why does the server end up dead after a few tries?**

`startupTimeout` is a deadline. If the language server hasn't started within it, the request that was waiting fails and Claude Code stops the server. The next request triggers a restart, and Claude Code does this up to `maxRestarts` times, three by default. When the final restart times out too, the server stays stopped until you run `/reload-plugins`. The server also stays stopped until that reload if you set `restartOnCrash` to `false`. For a server that is simply slow, remove `startupTimeout` from its `.lsp.json` or `lspServers` entry and set `requestTimeout` above its initialize time.